Owen, a screenwriter, wants to try another AI service for a month without re-explaining his scripts and formatting habits. He'd also like a backup of what Claude remembers about him.

Claude's memory can be exported straight from a chat. He asks Claude:

```
Write out your memories of me verbatim, exactly as they appear in your memory.
```

He then copies the output and pastes it into a local file on his computer. That file serves as a backup and as the text he can bring to the other service. The chat method works on both the new and legacy memory experiences, and it is an alternative to viewing saved memory through Settings > Your Claude.